**No `prefix_binding_mismatch` entry: how much it proves**

`prefix_binding_mismatch` is the reason on an `input_transformations` entry when a thinking block fails the Claude API's prefix check. A run with no such entry and no error vouches only for the blocks that were checked, and only in the sessions you ran. The result is empty evidence in four cases: the session contained no thinking blocks, your code strips all thinking, the model lacks preserved thinking (which `claude-opus-5-6` has), or the beta header `thinking-binding-controls-2026-08-01` wasn't sent and the model might let failing blocks through with no error.